**Are the spend limits endpoints only for Claude Enterprise?**

*We're a Claude Console organization and I'd like to cap spending per workspace from code. I found `client.beta.organization.spend_limits` in the Anthropic SDK, but it looks like an Enterprise feature.*

It is one of the Claude Enterprise endpoints, which Enterprise organizations call with a scoped key created in claude.ai by the primary owner. There is also an early-access preview for Console organizations. Those in the preview can use their admin credential on `.spend_limits` to set, read, list and delete spend limits, both on the organization and on its workspaces.

The preview covers only some Console organizations, so whether your per-workspace cap can be scripted depends on whether your organization is included.